Finding relevant images quickly improved by 70%, according to what the clients of one digital asset management provider reported. The change came after Claude was integrated into the platform, where it analyzes uploaded images and produces metadata such as captions and scene descriptions. Anthropic published this client-reported number in its case study of Wedia Group, whose CTO Olivier Grenet had called finding the image "the real issue."